Amara's agency runs agents on several clients' projects from one server. Her workaround for keeping files apart was to launch a separate copy of the app from each client's folder.

The Claude Agent SDK has an option for this. Sessions inherit the application's working directory by default, but a distinct `cwd` in the options of each session's `query()` call gives each one its own directory.

TypeScript (top-level `await`, so use a `.mts` file or set `"type": "module"` in `package.json`):

```typescript
import { query } from "@anthropic-ai/claude-agent-sdk";

for await (const message of query({
  prompt: "Summarize the files in this directory",
  options: { cwd: "/work/session-a" },
})) {
  console.log(message);
}
```

Python:

```python
import asyncio

from claude_agent_sdk import ClaudeAgentOptions, query


async def main():
    async for message in query(
        prompt="Summarize the files in this directory",
        options=ClaudeAgentOptions(cwd="/work/session-a"),
    ):
        print(message)


asyncio.run(main())
```

Amara supplies a different path for every client's session.